# Choosing the Right Delete a Memory Request: Claude API, Claude Platform on AWS, or Google Cloud

The beta Delete a Memory operation removes one memory from a memory store. The three curl requests below use the same method and end in the same path, and all of them send `anthropic-version: 2026-10-21` and `anthropic-beta: agent-memory-2026-07-22`. They differ in host and authentication, so pick the one for your platform.

**If you call the Claude API directly**, use `api.anthropic.com` and pass your API key as a bearer token.

```bash
curl https://api.anthropic.com/v1/memory_stores/$MEMORY_STORE_ID/memories/$MEMORY_ID \
    -X DELETE \
    -H 'anthropic-version: 2026-10-21' \
    -H 'anthropic-beta: agent-memory-2026-07-22' \
    -H "Authorization: Bearer $ANTHROPIC_API_KEY"
```

**If you use Claude Platform on AWS**, the host contains your region. The request is signed with `--aws-sigv4` and your AWS keys, and it adds a session token header and an `anthropic-workspace-id` header.

```bash
curl https://aws-external-anthropic.$AWS_REGION.api.aws/v1/memory_stores/$MEMORY_STORE_ID/memories/$MEMORY_ID \
    -X DELETE \
    -H 'anthropic-version: 2026-10-21' \
    -H 'anthropic-beta: agent-memory-2026-07-22' \
    --aws-sigv4 "aws:amz:$AWS_REGION:aws-external-anthropic" \
    --user "$AWS_ACCESS_KEY_ID:$AWS_SECRET_ACCESS_KEY" \
    -H "x-amz-security-token: $AWS_SESSION_TOKEN" \
    -H "anthropic-workspace-id: $ANTHROPIC_AWS_WORKSPACE_ID"
```

**If you use Google Cloud (Anthropic managed)**, send the request to `claude.googleapis.com`. The project and workspace appear in the URL ahead of `/invoke/v1/memory_stores`, the location is `global`, and the bearer token comes from `gcloud`.

```bash
curl https://claude.googleapis.com/v1/projects/$ANTHROPIC_GOOGLE_CLOUD_PROJECT/locations/global/workspaces/$ANTHROPIC_GOOGLE_CLOUD_WORKSPACE_ID/invoke/v1/memory_stores/$MEMORY_STORE_ID/memories/$MEMORY_ID \
    -X DELETE \
    -H 'anthropic-version: 2026-10-21' \
    -H 'anthropic-beta: agent-memory-2026-07-22' \
    -H "Authorization: Bearer $(gcloud auth application-default print-access-token)"
```

When moving a script between the two cloud platforms, note where the workspace ID goes: the AWS request carries it in a header, and the Google Cloud request carries it in the path.